An entry in `web_tools.allowed_domains` (`CMA_WEB_TOOLS__ALLOWED_DOMAINS`) admits a domain and its subdomains, so `example.com` also covers `docs.example.com`. When the list is set on a self-hosted Claude Managed Agents server, its domains are the only ones that agents can read through the web tools, `web_search` and `web_fetch`. The opposite approach is `web_tools.blocked_domains` (`CMA_WEB_TOOLS__BLOCKED_DOMAINS`), which names domains that no agent can read. Neither has a default. Set one of the two lists, never both.